If a TypeScript Agent SDK run routes permission prompts to an MCP prompt tool through `permissionPromptToolName`, denied tool calls by default produce no `"permission_denied"` event. A run that supplies a `canUseTool` callback and keeps `permissionPrompts` at its default of `'host'` works differently: the callback receives the prompts, and the stream announces the rejections Claude Code makes by itself without consulting the callback, apart from those decided on the `PreToolUse` hook path. The event in question is `SDKPermissionDeniedMessage`.